**Measured effect of pre-warming**

Pre-warming, which writes a shared prompt prefix into the Claude API's prompt cache ahead of real traffic, shortens the wait for the first answer. A Claude Cookbook test published November 2, 2026 ran Haiku 5.5 at low effort on a 146,000-token prompt and saw that wait fall from 1.0 to 0.8 seconds. Longer prompts gain more, since a cold read takes more time as the number of tokens to process rises.